**How do I register my own encryption key with Anthropic through the API? Which endpoint is it?**

Use Create External Key, a beta endpoint of the Claude API: send a `POST` to `/v1/organizations/external_keys`. The call creates a CMEK (customer-managed encryption key) external key config, a record holding the identity and auth coordinates of a key in your key management service (KMS). The new config is owned by the organization of whoever makes the call. It is organization-scoped, and Workspaces attach to it.

The endpoint accepts an `anthropic-version` header, which is an optional string, for example:

```bash
-H 'anthropic-version: 2026-10-21'
```

The JSON body carries `provider_config` to describe the key, and a successful call returns a `BetaExternalKey` object.